**One sequence for any Zoom Video SDK for Web feature**

To implement any feature of the Zoom Video SDK for Web, a developer needs to understand a single sequence, according to the partner-built Zoom plugin's video-sdk/web skill. A client is created, initialized and joined to a session; after that the media stream is fetched and used. Order matters, since the skill warns that `getMediaStream()` returns undefined unless it is called after `join()` completes. Written out as Create Client → Init → Join → Get Stream → Use, this universal formula is what the skill calls the SDK Architecture Pattern.